If a connector's authorization has expired, the fix is to reconnect it. If a tool is not connected at all, the fix can be exporting a campaign CSV. A growth pulse report gives the owner a remedy like this for every data source that was unavailable, and it lists those sources a single time, at the bottom of the page. The growth-pulse skill's output template, part of Anthropic's Small Business plugin, sets this rule and illustrates it with HubSpot and Google Ads.